Effort, the parameter for how many tokens Claude spends responding, carries stable status on seven platforms:

- Claude API
- Amazon Bedrock
- Amazon Bedrock (bedrock-runtime)
- Claude Platform on AWS
- Claude Models on Google Cloud (Anthropic managed)
- Claude Models on Google Cloud (Google managed)
- Microsoft Foundry

The feature is also eligible for zero data retention (ZDR), with the caveat that restrictions apply to Covered Models.